On call at night, Aisha finds a help-desk agent failing with a message about a bad signature. She assumes the stored data is corrupt, but the rest of the message points elsewhere.

The agent uses extended thinking with tools on Claude Sonnet 5.5, where each thinking block is tied to the system prompt, tools and messages before it. The Claude API's 400 for a mismatch reads:

```
messages.1.content.0: Invalid `signature` in `thinking` block. The block is bound to a different conversation. Remove the block, or set `thinking.block_binding.prefix_mismatch_behavior` to "drop_block". Content before this block differs from when it was created, first at `messages.0.content.0`.
```

The closing path names the first spot that changed, here the opening user message. The error offers two fixes: removing the block, or setting `"drop_block"`. With either, Claude Sonnet 5.5 continues without that reasoning. This rejection is the default for accounts created on or after August 31, 2026; older accounts opt in through the `thinking-binding-controls-2026-08-01` beta header.